Leila writes internal documentation for a game studio. The developers have added a security scanner to Claude, and she needs the exact names of the tools that do the scanning so that her onboarding guide spells them correctly.

The plugin is Snyk Security, from the Claude marketplace. Six of the tools in its listing concern scanning and bills of materials:

```
snyk_code_scan
snyk_sca_scan
snyk_iac_scan
snyk_container_scan
snyk_sbom_scan
snyk_aibom
```

The names echo the plugin's supported scanning types: source code analysis (SAST, Static Application Security Testing), Software Composition Analysis (SCA) of open source dependencies, Infrastructure as Code (IaC) checks, container image scanning, and Software and AI Bills of Materials (SBOM and AIBOM). Leila should note one irregularity when copying them: five of the names end in `_scan`, while `snyk_aibom` does not.